**Q: A coworker told me the Zoom plugin's Contact Center design covers scheduled callbacks as well as chat and video. I assumed it was just the live stuff. Were they right?**

Your coworker is right. In the Contact Center architecture of the partner-built Zoom plugin for Claude, published in Anthropic's knowledge-work-plugins repository, the Channel Service Layer consists of four channels:

- Chat
- Video
- ZVA
- Scheduled Callback

The Channel Service Layer is the third of four layers in that architecture. It comes after the Integration Surface and the Engagement State Layer and before the Persistence Layer. Scheduled Callback is listed there as a channel alongside Chat, Video, and ZVA.